Seven of the first ten answers were judged correct, giving the progress line `Processed 10/100 questions. Current Accuracy: 0.7000`, and each question took about 5 to 6 seconds. These figures describe the end-to-end evaluation of the basic retrieval augmented generation (RAG) pipeline in the Claude Cookbook RAG guide published July 2, 2024. That recorded run paired Claude 3 Haiku as generator with Claude 3.5 Sonnet as judge across 100 questions, so newer models will give other numbers. Anyone conserving tokens can consider skipping this full evaluation, which may also run into rate limits.